**Questions and answers: who actually runs `bash` when Claude calls it?**

*Anthropic defines the `bash` tool. Does Anthropic run the commands too?*
No. On Claude Platform, `bash` and `text_editor` have schemas written by Anthropic, but they are client tools. Your application carries out each operation, exactly as it does for a function that you wrote and described yourself.

*What makes something a client tool, if not who wrote the schema?*
The location where the code runs. That is the main dividing line in tool use with the Claude API. A client tool runs inside the developer's application, and a server tool runs on Anthropic's infrastructure. User-defined tools and the tools with Anthropic-defined schemas, such as `bash` and `text_editor`, sit together on the client side of that line.

*How does my program know that it has work to do?*
The Messages API response arrives with `stop_reason: "tool_use"`, and its content holds one or more `tool_use` blocks. Each block is a structured call from Claude. Your code performs the operation and replies with a `tool_result`, the block that carries the output back to Claude.

*Can a single response contain more than one call?*
Yes. The wording "one or more" is deliberate, so code that handles client tools should not assume a lone `tool_use` block unless the request asked for at most one call in each turn.

*Must I write the back-and-forth myself?*
No. Anthropic's SDK includes a tool runner that takes over the `tool_use`/`tool_result` round trip. The SDK runs your tools and sends the results to Claude automatically, which removes the hand-written code that reads each call and builds the follow-up request.